# Review comments on a draft onboarding guide to Claude skills

The draft introduces skills, the task-specific procedures that Claude loads when a request matches, to new users of the Claude apps. Five sentences need corrections.

**Draft: "To get a spreadsheet or slide deck, write a skill first."**
Anthropic already provides pre-built skills that create Excel, Word, PowerPoint, and PDF documents. These Anthropic skills activate automatically when relevant. Do mention that skills need **Code execution and file creation** turned on, since they run in Claude's code sandbox.

**Draft: "Skills are the feature for connecting Claude to outside services."**
That describes MCP connectors, which are connections that let Claude reach external services and data. A skill's purpose is the procedure for a task.

**Draft: "Partner skills are unrelated to connectors."**
Partner skills come from Anthropic's partners, who build them to work with their own MCP connectors. The guide should present the two together.

**Draft: "Skills exist only in claude.ai and the desktop app."**
Add two more places. The Claude Code CLI lets you create, install, and invoke skills, and your skills are usable while you work in the Microsoft 365 add-ins.

**Draft: "A skill written for Claude works only with Claude."**
Skills are built on an open standard, the Agent Skills specification at agentskills.io/specification. Other tools that adopt it can use a skill you wrote for Claude. Keep that condition in the rewrite, because the portability applies to tools that adopt the specification.